**Q: Is there a way to get my meeting notes into Claude? I keep retyping what was said on calls.**

Yes, the Claude Marketplace on claude.com lists a plugin called Krisp for this purpose. Krisp brings meeting context into Claude by way of transcripts and notes, and its tagline on the Marketplace page reads "Add your meetings context via transcripts and notes". The page, at claude.com/marketplace/plugins/krisp, carries an "Add to Claude" link, which opens in a new tab. Transcripts and notes are the two kinds of meeting material that the tagline names as the means by which that context reaches Claude.